**Q: I assume the Small Business plugin from Anthropic defaults to Salesforce when more than one CRM is hooked up. Right?**

It doesn't. The plugin's `crm-of-record.md` file treats HubSpot, Monday.com, Salesforce and Zoho CRM as peers. Whichever one is connected becomes the CRM of record, meaning the single CRM that the plugin's skills read.

When two are connected, the choice goes to the business owner. The plugin's router, which picks the right skill from a plain-English request, offers a multiple-choice question at its Step 5, and the owner names one CRM there. The skill then says which CRM it is using and reads only that one for the lead pool and pipeline totals.